If no reasoning appears between tool calls in a Messages API loop on Claude Haiku 4.5 or Claude Opus 4.5, check two conditions. The request has to use the deprecated extended thinking, and it has to carry the beta header `interleaved-thinking-2025-05-14`. Only that combination gives these two models interleaved thinking, the feature in which Claude considers a tool result before making another call or answering.